Version 1.6.0 of the Open Cybersecurity Schema Framework (OCSF), an open schema for security events, is the target of Anthropic's mapping for Compliance API Security posture activities. Validating against any other version requires checking the mapped attributes against that version first. Two examples show why. OCSF 1.7.0 uses `metadata.uid` as the identifier of the OCSF event itself and keeps the originating system's identifier in `metadata.original_event_uid`. OCSF 1.9.0 deprecates `actor.app_name` and prefers `actor.application`.